**Retry or repair? Reading the status of a CMEK failure**

The status code tells you how to react when a Claude Platform request fails over a customer-managed encryption key (CMEK) after setup. A 503 calls for another attempt: Anthropic was unable to reach the key, and the error is `cmek_key_unreachable`. A 400 calls for a fix on your side. If the key management service turned down Anthropic's call, you see `cmek_key_disabled`. If network access controls stopped the request, you see `cmek_key_network_blocked`.